Breaking connector usage out by product surface in the Claude Enterprise analytics API requires adding `group_by[]=product` to a Get Connector Usage request at `GET /v1/organizations/analytics/connectors`. Each returned row then says which product generated its activity, using the canonical Cost & Usage names: `chat`, `claude_code`, `cowork`, `office_agent`, or `chat_cowork_unified` for Chat and Cowork unified. That label is held in the row's `product` field, which does not appear in responses to requests that skipped this grouping.